**Sign-in with Claude for MCP connectors: an overview**

A connector is a remote MCP server that people add to Claude so that Claude can work with their account in another product. A developer can offer Claude itself as a way to sign in to that product. While adding the connector in Claude, a person can create a new account in the developer's application with their Claude account, or link an account they already have. The same Claude account then signs them back in later.

The option is in beta. It is meant for developers whose remote connector has a Verified listing in the Connectors Directory, and the developer sets it up with an OAuth app in the Claude Console.

Because signing up and connecting form a single flow that ends back in Claude, the developer gains four things. Claude users become customers without leaving the path they started in Claude. Fewer people abandon sign-up, since they don't create a separate login. The product meets people where they discover connectors, such as the directory or a suggestion in a chat. One login also serves the developer's app or website.

Underneath, the sign-in uses OpenID Connect (OIDC), a protocol for learning who a person is. Anthropic acts as the OpenID provider, and the developer's authorization server acts as the client. This sign-in is nested inside the OAuth flow that connects Claude to the developer's server, which produces two separate requests. The outer one travels from Claude to the authorization server. The inner one travels from the authorization server to `auth.claude.com`.